Twenty minutes before a call with a wholesale florist, an accountant named Tomasz realizes he needs the client's figures and a view of who still owes money. Using the Intuit Accountant Suite connector, which brings a firm's QuickBooks client books into Claude, he can request reports in plain language. The available reports are profit and loss, balance sheet, cash flow, trial balance, general ledger, and A/R and A/P aging. A/R stands for accounts receivable and A/P for accounts payable, so the A/R aging report is the one that answers his question about unpaid customer balances. He might type, "Show me the florist's A/R aging report and profit and loss." If the florist asks what sells best, Tomasz can also break down sales by customer or product, or create a custom report.